Internal use came before client deployment when one technology services company adopted Claude. The company tested Claude's value within its own engineering organization first, and Claude is now built into systems that the company constructs and operates on its clients' behalf. This sequence is reported in the claude.com case study about UST, a global digital transformation company whose clients include manufacturers, telecoms, banks, and healthcare organizations.